Anthropic's contact-sales page for healthcare administration, at claude.com/contact-sales/healthcare-administration, invites visitors to "Tell us about your use case." On it, Anthropic says that Claude helps healthcare payers in three ways: modernizing legacy systems, building agents for complex workflows, and reducing cost on G&A (general and administrative) tasks. The page describes this work as powered by AI aligned with the organization's values and compliance requirements.